**A colleague said that adding your own Skills to claude.ai is Enterprise-only. True? And what format does it take?**

Your colleague's list is too short. Custom Agent Skills on claude.ai are available on five plans: Pro, Max, Ultra, Team and Enterprise. On any of them, code execution has to be enabled.

As for format, claude.ai takes custom Skills as zip file uploads. A Skill is a directory that must contain a `SKILL.md` file with a `name` and a `description` in its YAML frontmatter, plus any scripts or reference files you bundle. The zip upload is how claude.ai receives Skills; the Claude API uses the `/v1/skills` endpoints for that purpose, and Claude Code reads Skill directories from the filesystem with no API upload.